Zapier write actions, as handled by the build-connector skill in Anthropic's Small Business plugin, receive the same scrutiny as read actions and an added confirmation gate. The skill's Zapier reference, `use-zapier.md`, explains the reason: writes have real, often irreversible side effects. It directs Claude to confirm the target whenever there is any doubt, and to put an approval gate on every write regardless of what the business owner asked for.